**Q: I thought every Claude model took `role: "system"` entries inside the conversation. Should I purge them from my database so nothing breaks?**

Keep them stored. Only select models accept `role: "system"` messages, and Claude Opus 4.7, for example, rejects them with a 400 error. Handle the difference per request, in the code that picks the model, such as your router. When the chosen model doesn't accept them, leave those messages out of that one request, and move any instructions or tool changes the model needs into that request's top-level system prompt and tools. You need the untouched history later: back on a model that accepts system messages, you send all of it with the original system prompt and tools.